Code that posts to `/anthropic/v1/messages` on Amazon Bedrock and reads an SSE stream is using the Messages API of Claude in Amazon Bedrock, whose endpoint is `bedrock-mantle`. Code that calls `InvokeModel` or `Converse` and handles AWS event-stream encoding is on the other Bedrock endpoint for Claude. That one is named `bedrock-runtime`.